Nobody on the team at a recipe-scaling tool for caterers noticed that a certificate had lapsed until Claude stopped reaching their kitchen data. The engineer on duty wants a checklist and doesn't want to guess at the order.

Their Claude Enterprise MCP tunnel uses a server certificate that the setup component issued. When such a certificate expires or doesn't renew, work in the cluster or on the first Docker Compose host:

1. If the last setup run failed, run setup again.
2. Run the renewal.
3. Run setup if the renewal's log asks for it, then repeat the renewal.
4. Put the new certificate in use.
5. Correct whatever stopped the daily renewal or this run.

Installs where you issue the certificate, and added Docker Compose hosts, skip this sequence. Research preview tunnels use it only on release 3.0.0 or later.